**Who reads the reason behind a Claude Code hook's decision**

Explaining a tool-call decision from a `PreToolUse` hook in Claude Code reaches different readers depending on the outcome. Allowed and deferred calls record the explanation in the debug log and nowhere else. A denied call passes it to Claude. A call sent for confirmation can show it to the user inside the permission prompt, except in a `-p` run where no one is there to answer and Claude Code denies the call, in which case Claude gets the text. The field carrying it, inside `hookSpecificOutput`, is `permissionDecisionReason`.